A drug safety physician wants to see where a draft protocol draws the line between pausing a drug for liver test changes and stopping it for good. The clinical-trial-protocol skill in Anthropic's anthropics/healthcare repository sets that line in its template hepatic toxicity table, using multiples of ULN, the upper limit of normal. ALT/AST elevation at Grade 3 (>5-20× ULN) or Grade 4 (>20× ULN) is held until ≤2.5× ULN or baseline. Grade 3 reduces one dose level only if recovery takes more than 14 days, while Grade 4 always reduces. Grade 3 bilirubin (>3-10× ULN) is held until ≤1.5× ULN and then reduced one level. Two findings mean permanent discontinuation: Grade 4 bilirubin (>10× ULN), and drug-induced hepatitis, defined as ALT/AST >3× ULN AND bilirubin >2× ULN. The skill's protocols are preliminary.